**Q: Is there a plain file over HTTP that describes an MCP server? Someone called it a "card."**

You're thinking of the MCP Server Card, a proposal numbered SEP-2127. As described in SEP-2575 (the Model Context Protocol's stateless proposal, created 2025-06-18), the Server Card defines a document for HTTP-based discovery of an MCP server at this path:

```
.well-known/mcp.json
```

Three properties make it a good fit for HTTP: no auth is required, it can be cached, and it can be indexed. It overlaps with the `server/discover` RPC, the discovery call from SEP-2575 that works across both HTTP and STDIO transports. SEP-2575 refers to the Server Card as a proposal and is itself a historical record, so consult the current MCP specification for authoritative requirements.